The `root-cause-capa` skill in Anthropic's Claude for Manufacturing plugin investigates why a defect happened by placing sensor, inspection and maintenance evidence on one timeline. It names timestamps misaligned across systems as its highest-risk failure mode. Claude is told to detect the misalignment and refuse to correlate, on the reasoning that "a spurious correlation stated confidently is worse than no answer." The investigation does not stop entirely: analysis that does not depend on time still runs, and the output states which analysis is which.